A newly saved Claude skill such as `variance-commentary` should get one test run. Start a new chat in the project that holds your finance files, type `/variance-commentary`, and give it the cost center and month you used in the original request. Then compare the skill's draft with the first one. When the following month closes, add that month's export to the project and run the skill again.